**Why the release name is missing from the sandbox objects**

Three pieces of the Kubernetes sandbox recipe in anthropics/anthropic-cli depend on specific object names: the defaults of the dispatcher, the name on the certificate, and the URL of the fetch container. For that reason, changing the Helm release name does not rename anything, and no release prefix appears on `cma-dispatcher` or `cma-sandbox`. This fixed naming is how the `cma-sandboxes` Helm chart is built.